**Exec form for plugin hooks that use `${user_config.KEY}`**

Exec form is the way a Claude Code plugin hook runs when it has an `args` array: each `${user_config.KEY}` plugin option reference becomes a single argument, and no shell sits in between. It fixes the error raised when a hook references `${user_config.*}` in a shell-form command.

```text
{"command": "<executable>", "args": ["${user_config.KEY}", ...]}
```

A second fix is to remove the reference from the command and have the hook script read the `$CLAUDE_PLUGIN_OPTION_<KEY>` environment variable.